A platform engineer is reorganizing the GitLab repository behind her company's plugin marketplace, and a plugin will vanish for one sync before it returns. The admin has been writing down every per-team setting in a spreadsheet in case they are lost.

On Claude Enterprise plans, the spreadsheet isn't needed. Group-level plugin overrides persist when a GitHub- or GitLab-connected marketplace is re-synced (GitLab sync is in beta). They are kept even when a sync removes the plugin, and they apply again if a plugin with the same name is later added to that marketplace.

Deleting a group is different. If a group is removed, for example from the identity provider, its overrides disappear from every plugin. Its former members go back to the org-wide setting, unless another of their groups has its own setting.